**Active user counts in Claude for Government**

Active user counts on the Claude for Government Analytics page and in the Organization Analytics connector were redefined in release 2026.11.03.1. A member counts only when Claude answered at least one of their requests in the period. Opening Claude Desktop without sending a message stopped counting. Past periods are counted the same way.